**`managedSettings.configuration` for Claude Code (Anthropic TypeScript SDK, beta)**

The `configuration` resource under `client.beta.organization.claudeCode.managedSettings` has two beta methods in the Anthropic TypeScript SDK. `retrieve` sends GET /v1/organizations/claude_code/managed_settings/configuration and reads the organization's Claude Code managed settings configuration. `update` sends POST to that same path and changes it. Neither method accepts an ID argument, only a params object, and each returns `BetaClaudeCodeManagedSettingsConfiguration`.

```typescript
const current = await client.beta.organization.claudeCode.managedSettings.configuration.retrieve({ ...params });
const changed = await client.beta.organization.claudeCode.managedSettings.configuration.update({ ...params });
```